`playbook-monitor` is an agent in the commercial-legal plugin of Anthropic's claude-for-legal repository. It watches for patterns in the deviations a user approves, a deviation being a departure from the team's playbook of contract positions. If the same deviation is approved five times, the agent proposes updating the playbook to match how the team actually practices. The practice profile template carries a matching setting under "Playbook monitor settings":

```
pattern_threshold: 5
lookback_months: 12
```